Recording who attended a board meeting starts with the board composition saved in the practice CLAUDE.md, but that list is only a starting point. The user still has to say which directors were present, which were absent, whether the absent ones had advance notice, and who served as chair and as secretary. The attendee list is either supplied by the user or, with an authorized calendar connector, pulled from the invite. These questions belong to the attendance step, Step 2, of the board-minutes skill in Anthropic's corporate-legal plugin.